# Pairing session: the first lines of a TypeScript Managed Agents client

Two engineers are reading the start of a client that hands a task to a Claude Managed Agents (beta) session and then follows the dynamic workflow runs that the agent starts.

```typescript
const stream = await client.beta.sessions.events.stream(session.id);
await client.beta.sessions.events.send(session.id, {
  events: [{ type: "user.message", content: [{ type: "text", text: task }] }],
});
loop: for await (const event of stream) {
  switch (event.type) {
    case "session.status_terminated":
      break loop;
    // other event types go here
  }
}
```

**Noor:** I would have sent the task and then opened the stream.

**Tomas:** The order is stream first, message second, so we await `stream(session.id)` and only then call `send`. Python follows the same order. Its `send` sits inside `with client.beta.sessions.events.stream(session.id) as stream:`, before `for event in stream:` starts.

**Noor:** Is there a different method for replying to a custom tool call later?

**Tomas:** No, `client.beta.sessions.events.send` does both jobs. It takes the session ID and a list of events, written `{ events: [...] }` here and `events=[...]` in Python. The task is a `user.message` and a tool answer is a `user.custom_tool_result`. Either way `content` is a list of blocks, like the `text` block above.

**Noor:** What is `loop:` doing in front of the `for await`?

**Tomas:** It labels the statement so that a case can leave it. A plain `break` exits only the `switch`, and the next event gets read. The cases that finish the work say `break loop`: the terminated case shown here, and a `session.status_idle` with `end_turn` when no run is open.

**Noor:** Does Python need an equivalent?

**Tomas:** It has no need for one. A `break` inside `match event.type` already leaves the surrounding `for` loop.